**Q: In my terminal, `/model` opens a picker and `/effort` gives me a slider. How do I change those from the browser or the Claude app while using Remote Control?**

Put the value directly after the command. When you drive a local Claude Code session from mobile or web over Remote Control, `/model` and `/effort` take an argument in place of the terminal picker or slider:

```text
/model sonnet
/effort high
```

`/fast`, `/color`, and `/rename` follow the same pattern, with the value passed as an argument. One exception applies to `/fast on`: if the session runs in server mode or the Desktop app, use the **Fast mode** switch in the model menu at claude.ai/code, which needs Claude Code v2.1.340 or later.